**Q: My alerting needs a severity on each finding from the Cookbook's scheduled repository reviewer. I added the field in the notebook, but the cron job's output hasn't changed. What did I miss?**

You changed only one of two copies. The companion script, `scheduled_review.py`, carries its own copy of the schemas and of the readers that parse the reply, so an edit in the notebook never reaches the scheduled job. Whenever you customize either one, change both. Adding the field is otherwise the intended approach: in this Claude Agent SDK (Python) recipe, the `output_format` schema declares the shape of the agent's structured reply, and the reply comes back validated against whatever you declare there, a per-finding severity included.